Three tools on a campground's reservation agent behaved in three different ways after a single update, and the developer wants to know what rule decided each one. She had added a bare setting for the first tool, copied back the existing setting for the second, and skipped the third.

In Claude Managed Agents on Amazon Bedrock (beta), those per-tool settings are entries in a toolset's `configs` (C#, Go: `Configs`), and what the request contains decides the result:

- The new entry named no permission policy, so it was saved with the policy the toolset had in that same request.
- The entry she read and returned kept its own policy, even though she changed the toolset's.
- The entry she skipped was dropped. Its tool now follows the toolset's settings, including whether the tool is enabled.

The third outcome deserves the closest look, since a dropped entry may have been the one disabling a tool.